Two problems had built up in one Anthropic sales rep's early agent setup. A single skill was being changed from lots of different conversations, and passing the setup to a teammate meant sending a zip file with skills and a few Markdown files, which the teammate uploaded to Claude before answering a round of setup questions. Wanting "to define each agent once, in one place" and to see every change, Shahboz Ibragimov moved the agents to Claude Managed Agents (beta), the managed agent infrastructure that Anthropic offers on the Claude Platform, as he recounted in October 2026.